**Q: Offboarding script in Go. I tried `client.Organization.Users.Delete` since invites have `Delete`, and it won't compile. What's the right name, and how do I list our users?**

For organization users, the Anthropic Go SDK names the method `Remove`. `client.Organization.Users.Remove` takes a context and the user ID, sends DELETE /v1/organizations/users/{user_id}, and returns `*anthropic.OrganizationUserRemoveResponse`. The HTTP verb is DELETE even though the Go method isn't called `Delete`.

Listing goes through `client.Organization.Users.List`, which takes an `anthropic.OrganizationUserListParams` query, sends GET /v1/organizations/users, and returns `*pagination.Page[anthropic.OrganizationUser]`.

```go
// client is your SDK client; ctx is a context.Context.
var query anthropic.OrganizationUserListParams
page, err := client.Organization.Users.List(ctx, query)

removed, err := client.Organization.Users.Remove(ctx, userID)
```

`Remove` has no params argument; the ID is all it needs besides the context.